Priya maintains an internal assistant built on the Claude Agent SDK. She wants one helper that can do anything a delegated job calls for and a second helper that only looks at files. A single system prompt for both has not given her that split.

Subagents fit here. A subagent is a separate agent instance that the main agent spawns for a focused subtask, and the `tools` field in its definition limits what it can do. For the all-purpose helper, Priya omits `tools` entirely. That grants full access, meaning every tool available to subagents. For the narrow helper, she lists the tools it needs, such as `["Read", "Grep", "Glob"]`.

Leaving `tools` out is therefore the most permissive choice, in both the Python and TypeScript SDKs. A definition with no `tools` field restricts nothing within the set available to subagents.